**Our Claude Enterprise spend limits don't come back sorted by date. Is something broken?**

Nothing is broken. Newest-first ordering applies to Claude Console organizations. For a Claude Enterprise organization, the beta List Spend Limits endpoint of the Claude API (`GET /v1/organizations/spend_limits`, sent with `anthropic-beta: spend-limit-reads-2026-09-26`) groups the limits by scope type, meaning the kind of thing each limit applies to. The groups appear in this sequence:

1. `organization`
2. `seat_tier`
3. `rbac_group`
4. `organization_service`
5. `user`

Inside each group, the limits follow a fixed order that is not creation order. If you need them chronologically, sort on the `created_at` field of each limit yourself.